**The iq_comment scopes**

`iq_comment` is a family of four Zoom IQ classic OAuth scopes for conversation comments. Per the Zoom plugin's scopes reference in anthropics/knowledge-work-plugins, `iq_comment:read` and `iq_comment:read:admin` cover only Get conversation comments. `iq_comment:write` and `iq_comment:write:admin` list that API plus Add new comments to the conversation, Edit conversation comment and Delete conversation's comment. Every one of these APIs appears in a current version and a version marked [Deprecated].